A front-end developer at an accounting firm is building a panel that shows staff what an agent has been equipped with for the current job. She wants to separate what Anthropic supplies from what her colleagues made, and her parser assumes every entry has one shape.

In Claude Managed Agents (beta API), Create Session (`POST /v1/sessions`) returns a session whose `agent` is the resolved definition, a snapshot taken at session creation. Two of its arrays mix types.

`skills` entries are one of:
- `BetaManagedAgentsAnthropicSkill`, a resolved Anthropic-managed skill
- `BetaManagedAgentsCustomSkill`, a resolved user-created custom skill

`tools` entries are one of:
- `BetaManagedAgentsAgentToolset20260401`
- `BetaManagedAgentsMCPToolset`
- `BetaManagedAgentsCustomTool`, a custom tool as returned in API responses

Her panel therefore needs two cases for skills and three for tools, and the skill type gives her the grouping she wanted.